**Worked example: merging an update into a stored multiagent configuration**

In Claude Managed Agents (beta header `managed-agents-2026-04-01`), an update of type `multiagent_20261001` is merged level by level when the agent's stored `multiagent` has that same type. Suppose this is stored:

```json
{
  "type": "multiagent_20261001",
  "advisor": {"type": "enabled", "model": "<advisor-model-id>"},
  "subagents": {
    "type": "enabled",
    "inline_agents": {"type": "disabled"},
    "predefined_agents": ["<agent-a>", "<agent-b>"]
  },
  "workflows": {"type": "disabled"}
}
```

The update sends:

```json
{
  "type": "multiagent_20261001",
  "subagents": {"type": "enabled", "predefined_agents": ["<agent-c>"]},
  "workflows": {"type": "enabled"}
}
```

`advisor` was omitted, so it keeps its stored value and the session's primary thread can still consult that model mid-turn. Sending `"advisor": null` would have removed it, because a null key takes its default and the advisor's default is disabled. An update that sends an enabled `advisor` object must include `model`.

`subagents` arrives with the same `type`, so its keys merge. `inline_agents` stays disabled. The list is replaced outright, leaving only `<agent-c>`. Had the update sent an empty list, the merged result would have inline agents disabled and no predefined agents, which breaks the rule that at least one must be named. Validation of that kind looks at the merged configuration.

`workflows` arrives with a different `type`, so the new object replaces the stored one and its omitted keys take defaults. Inline agents are enabled and `predefined_agents` is null, which means none. `<agent-c>` is not carried over, since the two lists, each limited to 20 agents, are independent. Sending `"workflows": null` would also have enabled workflows.